Learners who want to check their understanding as they study Claude on Vertex AI get a quiz after every topic module, eight in all, and then a final assessment quiz that brings the count to nine. After that assessment, the outline lists a completion badge. This is the quiz structure of "Claude with Google Cloud's Vertex AI", a course offered on Claude Academy.